**`.claude/output-styles/` in Claude Code**

`.claude/output-styles/` contains Markdown files, each defining an output style for Claude Code. An output style is a set of instructions that adjusts how Claude works. Commit a style here, such as a review mode, to share it with everyone on the project. In the terminal the styles are read at startup, so restart Claude Code after you add or edit one.